**What is the Ory Agent Plugin that shows up in the Claude plugin marketplace?**

The Ory Agent Plugin is Ory's plugin for Claude Code. Its marketplace listing describes it as "scaffolding skills, a local Ory instance, and authentication, authorization, and audit for every tool call." That covers three things. First, it supplies skills that scaffold work, such as setting up an authentication system or building an integration. Second, it provides a local Ory instance. Third, it applies authentication, authorization and audit to each tool call. The plugin's contents include an MCP server called Ory Claude MCP, six listed skills, three slash commands and six hooks.